An engineering manager at a travel company wants three answers about each release of her team's Claude plugin: what it contains, how its content scan came out, and who created it.

List Plugin Versions in the Claude Plugins API (`GET /v1/organizations/plugins/{plugin_id}/versions`) carries all three in nested fields of each PluginVersion object. The documented example shows them like this:

```json
"components": [
  {"description": "description", "name": "review-pr", "type": "skill"}
],
"content_scan": {
  "assessment": "warn",
  "reason": "credential_exposure",
  "status": "completed"
},
"created_by": {
  "email_address": "user@example.com",
  "type": "user_actor",
  "user_id": "user_01WxYzAbCdEfGhJkMnPqRsTu"
}
```

Each `components` entry has `name`, `description` and `type`. The `content_scan` object has `status`, `assessment` and `reason`, and `created_by` has `type`, `user_id` and `email_address`. The values above are examples only. Access requires a Claude Enterprise organization; Claude Platform (Claude Console) organizations and organizations with HIPAA readiness enabled cannot use the Plugins API.